**Q: No framework, plain JavaScript. What's the minimal code to hook an MCP App up to Claude Desktop?**

Import `App` from `@modelcontextprotocol/ext-apps`, create an instance with a name and a version, attach your handlers, and connect as the final step:

```javascript
import { App } from "@modelcontextprotocol/ext-apps";

const app = new App({ name: "My App", version: "1.0.0" });

// Register handlers before connecting
app.ontoolresult = (result) => {
  // Handle tool results
};

await app.connect();
```

Keep that sequence, with handlers first and `await app.connect()` last. The `app.connect()` call establishes communication with Claude Desktop, and an event handler such as `app.ontoolresult`, which receives tool results, won't be invoked until the connection exists.